# Glossary: Claude API key types and what ends each one

These entries describe the API keys found in a Claude Console organization, with attention to the event that makes each kind stop working. The distinction matters during offboarding, because removing a user from the organization affects keys differently depending on their type.

**Personal key.** A key linked to one user's account. Once that user is removed from the organization, the key no longer works.

**Service account.** A non-human identity, with an ID of the form `svac_...`, that service account keys and Workload Identity Federation tokens act as.

**Service account key.** A key that acts as a service account. Its lifetime follows the service account and not the person who created it: the creator can be removed from the organization and the key goes on working. Archiving the service account is what makes its keys stop.

**Workspace API key.** A key in one of the organization's workspaces. As a general rule it continues to work after a user is removed. The next entry gives the exception.

**Claude Code workspace key.** Any key in the Claude Code workspace. Each one is bound to the member who created it, so removing that member from the organization ends the key, even though keys in other workspaces survive the same event.

**Admin API.** The interface for managing an organization's members, workspaces, invites, and API keys programmatically. For API keys, its reach is limited to ones that already exist: it can read them, rename them, and change their status. It has no way to create a key. New keys are made in the Claude Console.